Allowing only the app's own traffic does not cover logging in to Claude Desktop with Claude for Government, since the user's default browser handles that step. On all devices, the browser has to get through to the agency's identity provider, to the Claude for Government host, and to one more host that is separate from it and supplied by the Anthropic representative. That additional host is the Claude for Government sign-in service, and together the three make up browser sign-in traffic.